**Sign-in works, but the MCP tunnel connector stays disconnected**

When members finish signing in through the browser yet a Claude Enterprise MCP tunnel connector doesn't connect, send the token exchange through the tunnel, since an unreachable token endpoint is the usual cause. Expect members to reconnect afterward. Route the authorization server through the tunnel first. Working with an Owner, put that route's tunnel hostname into the Tunnel OAuth configuration's **Token endpoint**, plus **Registration endpoint** if there is one. The proxy's log during a sign-in should then show the token request coming in and getting a reply from the authorization server.